**Q: I assumed the 25 required charts in the initiating-coverage skill are spread evenly across the report. Is that how it works?**

That assumption is mistaken, because the distribution is uneven. Task 4 (Chart Generation) of the initiating-coverage skill in Anthropic's anthropics/financial-services repository groups the 25 required charts under six report sections:

- Investment Summary has 1 chart.
- Financial Performance has 6.
- Company 101 has 7.
- Competitive & Market has 2.
- Scenario Analysis has 2.
- Valuation has 7.

Company 101 and Valuation are the largest groups at seven charts each, followed by Financial Performance with six. The remaining three sections share five charts between them.